`"disabled"` and `"between_tools"` are the two `thinking` types that turn off up-front thinking in the Claude API; only Claude Sonnet 5.5 accepts `"between_tools"`. Neither type takes a companion field. If `display`, `budget_tokens`, or `block_binding` sits next to either one, the request fails with a 400 `invalid_request_error`. The complete valid objects are:

```json
{"type": "disabled"}
```

```json
{"type": "between_tools"}
```